**Q: Turned off "Auto-updates" for our org, but someone's Claude Desktop version still went up. How?**

The setting leaves two paths open. On the Enterprise plan, turning off "Auto-updates" in Organization settings > Capabilities (beta) stops Claude Desktop from checking for and downloading updates. Users can still update from the app menu, and an update that was already downloaded still installs.

A few other conditions are worth checking. The setting needs Claude Desktop 4.29.0 or later, and it follows the account, so it doesn't apply to a personal account. A policy on the computer that sets the matching key wins on that computer, even if it's less strict. For Auto-updates, `autoUpdaterEnforcementHours` counts as a matching key too.